`results.json`, the results file of the `tau2` CLI from Sierra's tau2-bench, is created up front with `"simulations": []` and gets its entries only when the whole run finishes. Tailing it therefore shows no progress. Anthropic's Picking the Right Model setup guide says to wait for a backgrounded run to exit before inspecting results, for example:

```bash
until ! pgrep -f "tau2 run" > /dev/null; do sleep 3; done
```

Stdout is heavily buffered as well. Even a 1-task smoke test in the foreground prints nothing for 1-2 minutes before the metrics panel appears, and that silence does not mean the process is hung.